**`mid-conversation-tool-changes-2026-07-01` and `inline-tools-2026-09-15`**

`mid-conversation-tool-changes-2026-07-01` and `inline-tools-2026-09-15` are the two current beta headers for mid-conversation tool changes, the Claude API feature that adds and removes tools between turns while the cached prefix survives. The first adds tools by reference, and the second by value or by reference. Both use `tool_addition` and `tool_removal` blocks:

```python
{"role": "system", "content": [
    {"type": "tool_removal", "tool": {"type": "tool_reference", "name": "get_weather"}},
]}
```

Earlier previews had a different header and different block shapes, and both of those are deprecated. Claude Sonnet 5 doesn't support the feature.